While wiring a customer-feedback agent to Linear, a developer looks for somewhere in the server declaration to paste a token and finds nothing:

```json
{
  "mcp_servers": [
    { "type": "url", "name": "linear", "url": "https://mcp.linear.app/mcp" }
  ]
}
```

In Claude Managed Agents, the `mcp_servers` array has no auth field. The only way to authenticate an MCP (Model Context Protocol) server is an MCP credential in a vault, the platform's credential store. Both types, `mcp_oauth` and `static_bearer`, are keyed by `mcp_server_url`. When the agent connects to a server at that URL, the token is injected automatically.

So the developer stores a credential whose `mcp_server_url` is `https://mcp.linear.app/mcp`, then passes the vault's ID in `vault_ids` on session create. The URL ties the token to the server, and the reusable agent definition stays free of secrets.